**Runbook: piloting Inference hooks with one team**

Suppose a Claude Enterprise organization wants its support team to be the first group whose prompts go to its AI security server, the endpoint that Inference hooks ask for an allow or deny verdict. The team holds a custom role named `support-pilot`.

1. **Clear the exclusions.** An organization uses excluded roles or selected roles, never both. Remove every excluded role before you switch.
2. **Select the pilot role.** On the Inference hooks settings page, turn on **Limit by role**, set **Inspect** to **Only selected roles**, and choose `support-pilot` in the dialog box.
3. **Check how each pilot member is set.** Inspection needs two things: the member is set to **Custom roles**, and the member is assigned a selected role. Someone set to **User**, **Owner** or **Primary owner** stays uninspected even while holding `support-pilot`, so an owner's own prompts won't exercise the hook. If nobody meets both conditions, no member is inspected.
4. **Know the gaps.** During the pilot, requests with no member behind them skip inspection; API key requests and Claude Tag conversations in Slack are examples. A custom role with **Capability access** of **All capabilities** or **All generally available** is included only when you select it.
5. **Tell pilot users where to turn.** Under **Custom blocked prompt message**, enter up to 500 characters, such as a contact for exceptions. A denied user sees the server's `deny_reason` (when present), a blank line, and then that text.
6. **End the pilot.** Turn **Limit by role** off to inspect everyone. After you confirm, **Only selected roles** turns off and every excluded role is removed.